**Decision guide: a scheduled deployment or cron, and which credential**

Self-hosted Claude Managed Agents can start agent sessions on a timetable through a scheduled deployment. Three questions settle whether and how to use one.

**1. Does your own authorization service replace the built-in roles?** If it does, scheduled deployments aren't available on your server. Any that already exist stop running, and no alert tells you so. Have a scheduler such as cron start each session.

**2. Does the job need a repository or an uploaded file?** A self-hosted scheduled deployment can't use either one. The server takes memory stores as its only resources and user messages as its only initial events. When the job fits those limits, point your client at your server and create the scheduled deployment as you would on the hosted service. It is a good match for repeating work such as a nightly report, with a fresh session per run and no scheduler for you to maintain.

**3. What must the runs reach?** The credential used at creation fixes their access.

| Created with | Access that runs have | Point to watch |
| --- | --- | --- |
| A person's sign-in | They act as that person, with the default access of the `user` role | This holds for administrators too. If runs need another person's subagent, skill, or memory store, the scheduled deployment is saved but every run is refused. |
| The server API key | An administrator's access | Runs continue after you replace the key. |

Check the third answer before you create anything, since a successful save doesn't show that the runs will be allowed to start.